Swapping a placeholder for real prose is done with `str_replace`, once the user has chosen what a document section should say. Afterwards Claude either shares the artifact link or, when working without artifacts, says the text has been drafted in the named file. The user is then invited to read it and say what should change, with a note that specific feedback helps Claude learn for upcoming sections. This is the Drafting step in Stage 2 of Anthropic's doc-coauthoring skill, kept in the anthropics/skills GitHub repository.